The **Choose the scopes** step opens the process of creating an Enterprise Admin API key in claude.ai for a Claude Enterprise organization. In it, you list every scope (permission) that your program needs, since none can be added once the key exists. Leaving one out has a visible result: a call to an endpoint that requires the missing scope fails with `403 Forbidden`, and the error message names the scopes that the endpoint accepts.